**What does the Outcomes grader actually see?**

I'm curious how independent the checker in Claude Managed Agents really is. Does it inherit my agent's conversation? And could it skip the parts of my rubric that are a pain to verify?

It inherits none of the conversation. In Outcomes, a Managed Agents beta feature, the grader opens with a fresh context window holding nothing but the rubric and the artifact. It can't see the reasoning of the writer, the agent that made the artifact.

As for skipping, the platform does not let the loop continue until the grader produces a verdict on every criterion. No single prompt gives you that separation, however well it is written. Wording still matters, though: a vague rubric lets the grader approve without opening a source, so require concrete evidence such as a fetched page.